**Q: We're moving from the Claude API to Microsoft Foundry. Our monitoring reads the preserved-thinking diagnosis header. Will it carry over?**

The check carries over, but the header might not on successful calls. Preserved thinking, available on models such as Claude Mythos 5.1 and Claude Sonnet 5.5, verifies that the conversation before each `thinking` block is unchanged. Microsoft Foundry runs that check, as do Amazon Bedrock, Claude Platform on AWS and Google Cloud. On all of them, the response is the only place the result is visible. Whether the diagnosis header, which names the cause of a break, is forwarded on a 200 is up to each platform. Inspect what Foundry returns before relying on your monitor, and confirm in the platform's documentation that the opt-in controls are offered.